A school district's IT technician, Marcus, keeps a spreadsheet of classroom handsets that never matches reality. He wants a script that pulls the real list, registers new hardware and retires broken units. The Zoom Phone API covers this with five operations under its Phone Devices tag, as inventoried in the Zoom plugin in Anthropic's knowledge-work-plugins repository. Two act on the collection and three act on one device, identified by `deviceId`.

```
GET    /phone/devices              listPhoneDevices
POST   /phone/devices              addPhoneDevice
GET    /phone/devices/{deviceId}   getADevice
PATCH  /phone/devices/{deviceId}   updateADevice
DELETE /phone/devices/{deviceId}   deleteADevice
```

Marcus lists devices with the first call and adds a new one with the second. For a single handset he reads details with GET, changes it with PATCH and removes it with DELETE. All paths sit under the base URL `https://api.zoom.us/v2`.